**Q: How do I await the end of a Claude stream when I'm using `.on()` listeners in the Anthropic TypeScript SDK? My plan is a `new Promise()` that resolves from inside a listener.**

Drop the hand-written promise. Don't wrap the stream's `.on()` events in `new Promise()`, because the SDK already provides the thing to await: `finalMessage()`. It handles all completion, error and abort states internally, whereas a custom wrapper leaves you to cover each of those states yourself.

```typescript
const stream = client.messages.stream({
  model: "claude-opus-5-6",
  max_tokens: 64000,
  messages: [{ role: "user", content: "Hello" }],
});

stream.on("text", (delta) => process.stdout.write(delta));

const message = await stream.finalMessage();
```

The listener keeps doing the live display, and the awaited value is the complete `Anthropic.Message` object.